**Telling where a Zoom RTMS server is located**

The location of the server behind a Zoom RTMS stream can be read from its URL, which embeds a short airport/region code. Sydney, Australia appears as `syd`, Frankfurt, Germany as `fra`, and Singapore as `sin`. The two US locations are Washington DC, written `iad`, and San Jose, California, written `sjc`. The RTMS webhooks reference in the Zoom plugin for Claude tabulates these codes under the heading "Server URL Geo-Routing".